**Decision guide: how TAMKO chose where to point AI**

Roofing manufacturer TAMKO Building Products ranked its AI work by payback. Chairman and CEO David Humphreys told Anthropic that AI's real value is in improving the processes that run the business. "If you're using AI mostly to write emails and summarize reports, you're leaving money on the table," he said. TAMKO picked four business levers, and the figures below are its own.

**1. Reliability came first.** Humphreys valued each point of uptime on one TAMKO roofing line at about a million dollars a year when the company is sold out. TAMKO gained five points across its roofing lines in twelve months, with no extraordinary capital and no meaningful change in maintenance staffing.

**2. Inventory came second.** For raw materials, Claude helped set smarter reorder points than TAMKO's ERP system could. Inventory fell by $2.5 million in the pilot group, and another $5 to $6 million was expected. Maintenance parts had resisted a solution for more than 50 years; TAMKO's people analyzed 61,000 part numbers across every plant to spot duplicates and items no longer needed. Non-programmers were building their own tools to move parts between plants and cancel unneeded orders.

**3. R&D uses Claude as a thought partner.** While developing HailGuard, its newest shingle, the team considered two and a half times as many raw materials as it had for the product HailGuard replaces. It tested 50 percent more formulations and halved the development cycle.

**4. Pricing was still ahead.** Humphreys named it as the lever TAMKO was headed to next.